**Glossary: how a turn's errors affect scripts under async tools**

These entries apply to Claude Managed Agents sessions with async tools (beta, header `managed-agents-2026-04-01`), in which the agent starts scripts and the scripts make the tool calls.

**Closed call.** A call that the server finishes itself by writing a result with `is_error` set to `true`. When the server ends a script, it closes that script's open calls, including calls that wait on you.

**`exhausted` error.** A `session.error` event whose `retry_status` has the type `exhausted`. The type alone doesn't tell you the outcome. Some of these errors are stops and some end scripts: the thread not being allowed to run or to use its model ends them, and so does, on a subagent's thread only, an image, document, URL, or file that the Messages API can't accept.

**Stop.** An event that cuts a turn short, such as the budget, a refusal, `billing_error`, or the tool use limit. Most stops leave the agent's scripts open.

**Script-ending error.** An error that isn't a stop, at which the server ends the thread's scripts and closes their calls. One example is a `session.error` that ends the turn because of a safety check by Anthropic. Another is the `exhausted` error for a thread that may not run or may not use its model.

**Message that ends scripts.** On the primary thread, your next message has this effect after just one kind of stop: an `exhausted` error from outside a model request, other than those that have their own rules, such as the tool use and compaction limits. The message must come before the thread goes idle, and a script that waits only on you stays open. An error that comes as a thread starts to run again follows different rules.